Calls to async tools should be answered from the event stream as they arrive in a Claude Managed Agents session. The reason is that such a call can be outstanding while the session is still `running`, so a service waiting for an idle notification may never hear about it. That notification, the beta webhook `session.status_idled`, does cover other waits, including a needed tool permission approval and a pause for the next user message.